**I heard Cove got about 30% more accurate after switching to Claude. Is that right?**

The 30% figure refers to speed. According to the Cove customer case study published on claude.com, Cove, a visual AI workspace, saw 30% faster response times compared to previous solutions after integrating Claude. The case study does list improved response accuracy and context understanding as a separate result, and it attaches no number to that improvement. A third reported result was optimal performance from pairing best-fit Claude models to different use cases, with Claude 3.5 Sonnet and Claude 3 Haiku each handling specific functions.